The `ant` CLI, the command-line tool for Claude Platform, treats Amazon Bedrock's two endpoints differently. It does not sign requests for `bedrock-mantle`, the endpoint where Claude in Amazon Bedrock serves the Messages API, so cURL or the client SDK is the tool for that endpoint. The CLI can call `bedrock-runtime`, the endpoint of the `InvokeModel` and `Converse` APIs.